**`CLIJSONDecodeError` on very large messages. Why?**

*Small runs are fine in the Python Agent SDK, but a run with a lot of output fails with this error. Is there a size limit somewhere?*

There is one, and exceeding it raises that error. The `max_buffer_size` field of `ClaudeAgentOptions` is the longest single message the SDK accepts from the Claude Code CLI, measured in characters. Its default, `None`, uses 1,048,576. A longer message raises `CLIJSONDecodeError`.

If an oversized message is the cause in your case, set a higher integer:

```python
from claude_agent_sdk import ClaudeAgentOptions

options = ClaudeAgentOptions(max_buffer_size=4_194_304)
```

The limit applies to each single message, not to the conversation as a whole.